A web fetch call on the Claude API divides its work between the model and the API. With a supported model such as `claude-opus-5-6`, the sequence is:

1. Claude determines from the prompt and the available URLs when to fetch.
2. The API retrieves the full text content at the URL.
3. If the target is a PDF, the API returns base64-encoded data and processes it like a directly attached PDF document.
4. Claude analyzes the fetched material and responds, with citations as an option.